**Before and After: Rewriting a Muddled Claude API Cost Summary**

Here is a draft written at the end of a `/claude-api cost-optimize` pass, the workflow that lowers Claude API cost per completed task.

> *Changes, biggest saving first: (1) smaller model, (2) prompt caching, (3) lower effort. All recommended.*

The draft collapses two deliverables into one line. Three edits repair it.

**Edit 1: restore the first deliverable.** A pass hands over a cost profile and plan, and separately a set of changes. The profile and plan brings together the assumptions on scope, quality bar and baseline, the token profile, the levers (cost-reducing changes) that were chosen with the measured expectation for each, and the levers deliberately skipped with reasons. The draft has none of this.

**Edit 2: separate ranking from sequence.** Sorting by largest possible saving is correct for the shortlist table, which is ordered by savings ceiling and captioned "ranked by savings ceiling, not application order." The diffs follow a different rule. Free wins, which cut cost without lowering quality, come first. Effort and budgets follow, and model changes are last.

**Edit 3: give each diff a status.** "All recommended" hides what happened. Each diff takes one tag from *applied and measured*, *proposed* and *needs an eval*, and the first is available only where the user approved the measurement runs.

Assume that the user approved runs for caching and that the project has no eval (quality test) fit to judge the tradeoffs. The changes now read:

```
1. Prompt caching   - applied and measured
2. Lower effort     - needs an eval
3. Smaller model    - needs an eval
```

The smaller model may still sit in the top row of the shortlist while being the last numbered diff.